# Worked example: three keys, one plugin download

A company runs two Claude Enterprise organizations, East and West, linked under one parent, and both have access to the Plugins API. An administrator wants the files of a plugin in a West member's personal marketplace, a container for plugins owned by that member. The request is:

```http
GET /v1/organizations/plugins/{plugin_id}/versions/{version}/content?organization_id=<West UUID>
```

**Key A has `read:plugins` and was created in East.** Its scope can download members' personal plugin files, even those hidden from claude.ai's admin settings, but only within East. Keys with `read:plugins` or `write:plugins` never leave their home organization, so naming West yields `404`.

**Key B has `read:org_audit`, is bound to the parent, and was created for all linked organizations.** It may download the West member's files by passing `organization_id`. Had the administrator typed the word "West" in place of a UUID or `org_` ID, the response would be `400`. Naming an organization outside the parent, or one without Plugins API availability, would give `404`.

**Key C has only `read:compliance_org_data`, is bound to the parent, and has no organization of its own.** With the Compliance API on, it can fetch the same files as Key B. With the Compliance API off, every request it makes returns `404`. A key that does have its own organization behaves differently in that state: holding `read:compliance_org_data` with neither `read:plugins` nor `read:org_audit`, its `GET` requests return `400`.

After downloading with Key B, the administrator might look for the event in the Compliance API Activity Feed. The feed can record such downloads, though it does not guarantee an entry, so a missing record does not prove that no download happened.